**Q: Which citation mistakes does claude-for-legal's brief skill consider toughest to spot, and how does it look for them?**

Partial support. According to the brief-section-drafter skill in Anthropic's claude-for-legal repository, the hardest errors to catch are cites that back part of a claim but not all of it. The skill prescribes a three-step method: read the proposition the brief makes, read what the cited material actually holds, and compare the two element by element. If a sentence in the brief asserts three things and the cited passage supports only the third, that comparison is where the gap shows up.